The Bitsight MCP server connects Claude to Bitsight using the user's own identity, according to the Bitsight listing in the Claude marketplace. The listing says the server respects the user's Bitsight role-based access controls, access groups, and subscriptions. As a result, the listing states, it never reaches data that the user isn't already entitled to see.